**Q: I came across an Anthropic repo called riv2025-long-horizon-coding-agent-demo. What does it actually do?**

The GitHub repository anthropics/riv2025-long-horizon-coding-agent-demo holds the Long-Horizon Coding Agent Demo. It is an autonomous agent system that takes GitHub issues as its input and builds full-stack applications from them. Two technologies sit underneath it: AWS Bedrock AgentCore, which the demo's workflow invokes to start a build, and the Claude Agent SDK. A person files an issue with a feature request, and after approval a Claude agent builds that feature. The project was made for the AWS re:Invent 2025 demo, and the repository is now archived and no longer maintained.